**Narrowing a workspace list with the Anthropic PHP SDK**

To filter a list of workspaces by their IDs, PHP developers need `anthropics/anthropic-sdk-php` 1.5.0 or later; that release, dated 2026-11-04, introduced the filter under the name `ids`. The list workspaces call had already gained one option about a month earlier, when version 0.55.0 (2026-10-06) shipped the `include_default` parameter.